After a dependency update, an analytics developer finds that her dashboard of pre-call test results shows empty columns for browser basics and supported features, though the tests still run.

A renamed field is one thing to check. According to the probe-sdk skill in the Zoom plugin for Claude, a typical Zoom Probe SDK final report includes the network diagnostic result, basic info entries and supported feature entries, but field names may vary by version:

```text
basicInfo          vs  basicInfoEntries
supportedFeatures  vs  featureEntries
```

Code that reads only `basicInfo` and `supportedFeatures` would miss data named `basicInfoEntries` and `featureEntries`, and the reverse. The skill therefore recommends version-aware adapters, a layer that reads the report according to the SDK version in use. She adds such an adapter between the final report and her dashboard.